From Look into on the first run to Expected on the second, a control's verdict can change in the Compliance API's daily Security posture check while the endpoint response stays identical. At first, an `attestation` in `state` `review_due` has no stored activity, which is row 10, and a stand-in record called a placeholder is stored immediately without review. The next run compares the response with that placeholder and lands on row 5, where `review_due` is acted on once. The sample control that follows this path is `oauth_conditional_access`.